"Is there anything about our account that could rule this out?" asks the developer of a pottery studio's class-scheduling app, who wants a hosted agent to rebuild the term calendar and has never looked at the organization's settings.

One setting matters. Claude Managed Agents, which is in beta, runs sessions in a sandbox: either an Anthropic-managed cloud sandbox or a self-hosted one on your own infrastructure. Both kinds require an organization that does not have HIPAA readiness enabled. With it enabled, the organization fails the requirement for cloud and self-hosted sandboxes alike.

If it is off, no beta application is needed for either type. The developer supplies credentials for the Claude API or for a cloud platform that offers Managed Agents, plus a beta header on each request: `anthropic-beta: managed-agents-2026-04-01` in raw HTTP, or set automatically by the SDK and the `ant` CLI.